`client.beta.messages.tool_runner()`, in the beta namespace of the Anthropic Python SDK, replaces the agentic loop that a developer would otherwise write for a Claude agent with multiple tools, parallel calls and error handling. Error wrapping, result formatting and conversation management happen internally. Each tool is an ordinary function decorated with `@beta_tool`, which derives the input schema from the signature, and `.until_done()` returns the final message.

```python
import json

import anthropic
from anthropic import beta_tool

client = anthropic.Anthropic()


@beta_tool
def list_calendar_events(date: str) -> str:
    """List all calendar events on a given date.

    Args:
        date: Date in YYYY-MM-DD format.
    """
    return json.dumps(
        {"events": [{"title": "Existing meeting", "start": "14:00", "end": "15:00"}]}
    )


final_message = client.beta.messages.tool_runner(
    model="claude-opus-5-6",
    max_tokens=1024,
    tools=[list_calendar_events],
    messages=[{"role": "user", "content": "What do I have on March 30, 2026?"}],
).until_done()
```